If WebSearch is off in Claude Desktop's Cowork, Chat, and Code tab for users signed in through a Claude apps gateway, look at the policy in `gateway.yaml` that matches them. The tool gets switched off by a combination of two keys in one policy: a `desktop` key, and a `code` block that actually holds Claude Code settings.